**Tools in the Kahoot! plugin**

The Kahoot! plugin for Claude, listed in the Claude marketplace with the tagline "Create kahoots instantly", provides five tools. A kahoot is the ready-to-play multiple-choice activity that, according to the plugin's listing, AI generates from a user's PDF, meeting notes, or idea. The tools are named as follows:

```
create_or_update_kahoot
get_kahoot
get_kahoot_editor_url
get_workspaces
preview_kahoot
```